**Q: Some of my long Claude responses stop at a limit before they finish. Does the Anthropic C# SDK have a way to pick up where a response left off?**

Yes, as a beta feature. Version 13.25.0 of the Anthropic C# SDK (2026-12-22) added support for resumption and server timeouts. To continue a response that stopped at a limit, send the `resumption-2026-10-08` beta and enable `resumption`. A separate setting, `server_timeout_minutes`, sets how long the server works on a request.

Two related additions shipped in that release: a helper called `BetaAutoResumeHandler`, which resumes turns that stop early, and the ability for threads to resume a turn from its token. One caution when upgrading: the same version turned `stop_details` in the beta types into a union, so check its type before reading a refusal's fields.